# Four mistaken beliefs about `status: "running"`

With async tools in the Claude Messages API, a `tool_result` can set `status: "running"` (a running result) and be followed by more results for the same call (late results). Several limits apply.

**"Any tool can report that it is running."** Only a custom tool that the request defines can. Calls to the bash tool or the wait tool can't be async, and a running result for one returns the 400 error `only when the call's tool is a custom tool that the request defines`. Replace that call's results with one final result, sent when the tool has finished. If the tool is custom and its definition was removed, restore the definition and keep it in all later requests.

**"A custom tool is enough."** The caller matters too. In programmatic tool calling, code that Claude wrote makes the call, and such a call can't be async. A running result returns ``a `tool_result` for a call made by a program``. To have Claude call a slow tool directly, omit `allowed_callers` or set:

```json
"allowed_callers": ["direct"]
```

**"Claude's code waits until the job is done."** It waits about 4 minutes. Shorter work gets one final result on completion. Longer work gets one final result inside that time, stating that the work continues. Claude can get the output from a later tool call, such as one to a status-reporting tool.

**"A lone `tool_reference` block is fine anywhere."** In a running or late result it returns ``a `tool_result` that holds a `tool_reference` block``, even with nothing beside it. These blocks go in a call's single final result, and other content next to them returns `cannot be mixed with other content`.